When a deployment's sessions should begin with a stated deliverable and a way of grading it, the Anthropic Terraform provider splits that into three optional settings. What the agent should produce is written in `description`, the grading method is supplied as `rubric`, and the limit on eval→revision cycles is `max_iterations`. Together they make up the `user_define_outcome` event within `initial_events` on `anthropic_beta_deployment`.

```terraform
initial_events = [
  {
    user_define_outcome = {
      description = "A daily order summary."
      rubric      = { file = { file_id = "..." } }
    }
  },
]
```